**Putting it all together in Python: custom browser driver, URL policy, streaming. What does the final script's main part look like?**

With the Anthropic Python SDK's browser toolset (beta), open your driver in a `with` block, create the tool runner inside it, and iterate:

```python
client = Anthropic()
with MyBrowser(backend, url_policy=url_policy) as browser:
    runner = client.beta.messages.tool_runner(
        model="claude-opus-5-6",
        max_tokens=1024,
        tools=[browser],
        messages=[{"role": "user", "content": "Open example.com and tell me the page heading."}],
        stream=True,
        run_tools_eagerly=True,
    )
    for stream in runner:
        print(stream.get_final_message())
```

`MyBrowser` is your subclass of `BetaAbstractBrowserToolset20260801`, `backend` your automation wrapper, and `url_policy` the function that refuses unwanted `navigate` URLs. The eager flag lets a call start before the response ends. TypeScript swaps three pieces: it loops with `for await`, reads each message with `await stream.finalMessage()`, and calls `await browser.close()` in a `finally` block.